Six files don't need six commands. Take a repository with two Claude API agents (`agents/lead.md`, `agents/reviewer.md`), a skill (`skills/pr-summary/SKILL.md`), an environment (`environments/cloud.yaml`), a memory store (`memory_stores/review-notes.yaml`), and a deployment (`deployments/nightly.md`). A single run of the `ant` CLI can handle them all and leave each one recorded in the lockfile `claude-lock.json`. Pass the directory to `ant apply`, which needs version 1.30.0 or later (1.40.0 or later if the lead names the reviewer by path in `predefined_agents`):

```bash
ant apply .
```